**If I give Claude exact tab names and a formula, how much freedom does Anthropic's xlsx skill leave it to "improve" my layout? And is there a default look?**

The xlsx skill in the anthropics/skills repository tells Claude to follow the user's spec literally. Tab names and column headers are to be exactly as given, and the formula used is the one the user spelled out. In the skill's words, "A redesign that computes something else fails, however elegant." On appearance, the skill calls for a professional font throughout, naming Arial and Times New Roman, unless the user says otherwise. When Claude edits an existing file, that file's conventions override the skill's guidelines.